A language-tutoring app on the Claude API carries a long system prompt describing its teaching style, while a sibling vocabulary-lookup tool has a short one. The team assumes the tutor costs more per case because of its word count, and sets a maximum prompt length.

Length predicts cost poorly. In a measured decomposition, longer but inert prompt text, meaning text that triggers no action, was nearly free. Cost scaled with the extra actions a prompt set off, such as additional tool rounds.

One condition matters: inert text is nearly free only when it is cached. The team should confirm that cache breakpoints are set, that the cached prefix holds no dynamic content, and that `cache_read_input_tokens` is nonzero in responses. With caching healthy, counting triggered actions in each app's transcripts is more useful than counting words, and the result should be confirmed on the team's own eval.